Getting the styles for Zoom's ready-made video components into an Angular app takes one configuration entry. The CSS file `videosdk-zoom-ui-toolkit.css` is listed by its `node_modules` path in the `"styles"` array of `angular.json`, as shown below. This is the Angular setup step for the Zoom Video SDK UI Toolkit given by the Zoom plugin in Anthropic's knowledge-work-plugins repository.

```json
"styles": [
  "node_modules/@zoom/videosdk-ui-toolkit/dist/videosdk-zoom-ui-toolkit.css"
]
```